**`--base-dir` on Windows and gateway keepalives in Claude Code 2.1.229**

`--base-dir` became a required, explicit flag for starting Claude Code's self-hosted runner on Windows in version 2.1.229, since Windows has no default checkout directory. The release also added SSE (server-sent events) keepalive pings to the gateway's streaming responses. These pings are sent during long thinking pauses and prevent idle-timeout disconnects on Vertex and Bedrock upstreams.